**Preparing software ahead of a design session**

Getting the open-source structure-prediction and design programs in place is work done in advance of the Claude Code session. The location depends on the setup: directly on the GPU machine for a local run, or inside the jobs' container image when GPU steps are submitted to a cluster. Every tool comes from its own repository, with a licence check against organisational policy. Binder Gauntlet, the `binder-gauntlet` skill in Anthropic's `anthropics/life-sciences` repository, sets these rules and names the local and cluster setups Route A and Route B.